**Is there anything specific to Docker Compose about naming the SMTP server for self-hosted Claude Managed Agents?**

Yes. On Docker Compose, write out the SMTP server's full hostname in `mail.host`, not a shortened form of it:

```yaml
mail:
  host: smtp.example.com
  from: cma-server@example.com
  recipients:
    - alerts@example.com
```

Here `smtp.example.com` is the full hostname, and `smtp` by itself wouldn't be. The general rules for `mail.host` apply too. The value can't contain a port, and the SMTP server's certificate has to match it. Although an environment variable named `CMA_MAIL__HOST` exists, a Docker Compose deployment keeps this setting in the settings file. The password is the only email setting that goes in `.env`.